**We're on Claude Enterprise and a lot of our context lives in Slack. Is there a way for people to work with that from inside Claude?**

Yes, the Slack MCP in Claude Enterprise does this. It lets employees pull Slack context into Claude and act on it directly, as described in Anthropic's Salesforce case study, originally published Oct 26 2026. The direction matters when comparing options. With the Slack MCP, Slack context comes into Claude. The study also describes Claude Tag, for which Slack was the launch partner and which lets teams hand work to @Claude in any channel, and Slackbot, the Claude-powered AI assistant built into Slack.